**`client.files.list` and `client.files.delete`**

`client.files.list()` and `client.files.delete()` are Files API methods in the Anthropic Python SDK. The first lists all files and can be iterated directly in a `for` loop, where every entry exposes `filename` and `created_at`. The second removes one file, chosen by its `file_id`, the kind of identifier that Agent Skills return for documents they create.

```python
for file in client.files.list():
    print(f"{file.filename} - {file.created_at}")

client.files.delete(file_id=file_id)
```